**Why does a dynamic workflows session need a budget?**

*Q: I'm setting up dynamic workflows in Claude Managed Agents. It's one session, so I figured token use would look like one agent's. Do I really need a budget?*

You do. Dynamic workflows in Claude Managed Agents (beta) consist of many agents working through a job's pieces in phases, and every agent in a run uses tokens. A single session therefore covers the token use of all those agents, not just one, which is why the session needs a budget.

When you set it, note the unit: a Managed Agents budget amount is expressed in cents, so "500" means $5. Plan the budget as part of the design whenever your work fans out across agents or runs as a team.